**Q: My reading of Anthropic's founder guide is that the hard part now is deciding what to make, not whether you're able to make it. Have I got that right?**

Yes. The chapter "Same job, new rules" in Anthropic's *The Founder's Playbook: Building an AI-Native Startup* ends its argument with this sentence: "The bottlenecks are no longer what you can build, but what you choose to build." The conclusion follows from the playbook's claims about speed. It says AI compresses quarters into weeks across the Idea, MVP, Launch and Scale stages, and that a working prototype now takes a clear problem and a few focused sessions with a coding agent. On that account, the constraint on a founder moves from the ability to build to the choice of what to build.